Hoping to finish faster, a novelist's technical assistant plans to have several AI agents draft different chapters of a story outline at the same moment, although each chapter depends on what happened in the one before.

Running agents simultaneously and merging their results is a parallel workflow, and Anthropic's article "Common workflow patterns for AI agents—and when to use them" (March 5, 2026) advises against it in four situations:

- Agents need cumulative context or must build on each other's work
- Resource constraints like API quotas make concurrent processing inefficient
- There is no clear strategy for handling contradictory results from different agents
- Aggregating the results becomes too complex or degrades output quality

The outline falls under the first case. In a parallel workflow the agents don't hand off work to each other, so a later chapter's agent would not receive the earlier chapter.